**Q: Memory and outcomes both sound a bit magical to me. How does the Research Desk workshop explain them?**

Anthropic's Research Desk workshop for Claude Managed Agents (anthropics/cwc-workshops) covers both in Act 3, "One company, done properly."

On memory, its lesson is: "Memory is a mounted resource with instructions, not magic." In TODO 5 (`src/lib/analysis.ts`) you attach the desk's shared memory store when an analyst session is created, as a `memory_store` resource with `read_write` access and mount instructions.

Outcomes work by describing what "done" looks like, supplying a rubric, and letting the platform grade the work. In TODO 6 (`src/lib/sessions.ts`) you implement the `user.define_outcome` kickoff event.